Writing "Run the tests after every edit" in a skill works better than writing "Run the tests", because the longer form covers the entire task. The reason lies in how Claude Code loads skills: the content is added to the conversation at invocation, and the file is not read again on subsequent turns. This advice is for guidance that calls for Claude's judgment; a rule that must always hold belongs in a hook rather than in `SKILL.md`.